**How should I lock down the environment before Claude starts clicking around in it?**

The README of the Anthropic Computer Use Demo (anthropics/claude-quickstarts), which describes computer use as a beta feature, suggests three environment precautions for minimizing risk, each tied to a specific danger:

- Run it in a dedicated virtual machine or container with minimal privileges. This guards against direct system attacks or accidents.
- Avoid giving the model access to sensitive data, such as account login information. The aim here is to prevent information theft.
- Limit internet access to an allowlist of domains, which reduces exposure to malicious content.

The README presents these as precautions to consider, and notes that computer use risks are heightened when the model interacts with the internet.